**Q: Does the merchant agent in anthropics/commerce-agents always compare against the previous period? I figured that was the fixed baseline.**

It isn't fixed. The `performance-insights` skill tells the merchant agent to choose the comparison period to suit the question and to name the one it chose. The skill lists three cases. The prior period fits a question about how the week went. The same period last year fits a swing that could be seasonal. Before and after a change fits a question about that change. The prior period does arrive with `get_business_snapshot`, as `compare_to` and the change percentages, but it is only one of these three choices.